# A handover conversation about Security posture mismatches

An engineer is handing over a job that compares Claude Compliance API attestation activities, stored in a security information and event management (SIEM) system, with the Security posture endpoint.

**New owner:** We ingest the Activity Feed already. Why compare anything?

**Engineer:** Activities can arrive late, and the endpoint shows only the present, with no history. Each can reveal a change the other doesn't. If we only reported current results, we wouldn't run the check.

**New owner:** Many controls have an `attested`, `changed`, or `renewed` activity but a `null` `attestation`. Is that lost data?

**Engineer:** Often it's Expected. For `control_failed`, it's fine when `status` is `failed`, whatever the automatic check gives, or `not_attested` from the `review_date` on, in UTC. From that date on we act once when `status` leaves `failed`. For `accepted_risk` with `passed`, `matches_profile`, or `exceeds_baseline`, we store a placeholder, a record that stands in for what one source lacks.

**New owner:** What about `completed`?

**Engineer:** It's usually Expected, provided `status` isn't `not_attested` and isn't `failed` with a `null` `current_value`. There's one urgent exception. Take a `completed` activity whose `created_at` is later than our first run, meaning the `evaluated_at` of the organization's first 200. If the first run that compares it shows a `null` attestation and `failed` with a `current_value`, the Security posture page may show a failing check as Passed. We flag that for review with no wait.

**New owner:** And a `null` attestation that no other rule covers?

**Engineer:** Most likely someone cleared it. That's a Look into: store a placeholder and flag it for review once.